Claude for Financial Services, Anthropic's GitHub repository anthropics/financial-services, is licensed under the Apache License 2.0. The repository holds reference agents, skills and data connectors for workflows in investment banking, equity research, private equity and wealth management, which can be installed as Claude Cowork plugins or deployed through the Claude Managed Agents API.